Section 7 of the NIH/FDA clinical trial protocol template, which Anthropic's clinical-trial-protocol skill uses, recognizes two ways a person's participation can end: participants may withdraw voluntarily from the study, or the principal investigator (PI) may discontinue a participant. Its guidance tells authors that the protocol should state which adverse events would result in discontinuation of the study intervention or in participant discontinuation/withdrawal.